**Data locations for the Code tab of Claude Desktop**

The Code tab of Claude Desktop, which runs Claude Code locally, stores data in three places. Transcripts go in `~/.claude/projects/`, next to transcripts from terminal sessions; on Windows, `~` stands for `%USERPROFILE%`. Other data goes in the Claude Desktop data folder. Worktrees are usually found in `<project-root>/.claude/worktrees/`, or in whichever folder the **Worktree location** setting names.